**Positional arguments shift by one in PHP object construction**

Positional calls need a close look when you move PHP code to the Claude SDK version for API version `2026-10-21`. On classes whose required `type` can hold one value, that parameter is removed, and every argument after it moves up one place. Named calls fail differently: PHP throws "Unknown named parameter" if `type:` is still passed. In both styles the fix is to remove the type argument. The method affected is `with()`, shown here for a beta Managed Agents text block:

```php
ManagedAgentsTextBlock::with(text: 'Hello Claude!');
```